**Restoring a skill from `~/.claude/skills/.trash/` in Claude Code**

`~/.claude/skills/.trash/` holds personal skill folders that Claude Code moved out of `~/.claude/skills/`, placed inside a timestamped folder. To restore a skill, move its folder from the timestamped folder back into `~/.claude/skills/`:

```bash
mv ~/.claude/skills/.trash/TIMESTAMPED_FOLDER/my-skill ~/.claude/skills/
```

Replace `TIMESTAMPED_FOLDER` and `my-skill` with the real folder names. The move has to happen before Claude Code deletes the trashed folder.